Up to 8 hours a month went to financial admin for the small businesses banking with Qonto before its AI agents arrived. The time went into volume: a separate manual transfer for each of 15 or 20 pay slips, and invoices typed in one by one from a CRM or spreadsheet. Insight was lost as well, since owners tracked cash flow in spreadsheets built by hand and did not use their account data for decisions. The 8-hour figure comes from Forrester's analysis for Qonto's customers, cited in Anthropic's case study.